**Q: A colleague told me Claude's web search is limited to paying subscribers in the US. Is that still true?**

That was true at launch but stopped being true in May 2025. Anthropic first released web search on March 20, 2025, as a feature preview for all paid Claude users in the United States, and said free-plan support and more countries were on the way. An update dated May 27, 2025, then announced: "Web search is now available globally on all Claude plans." Your colleague is describing the original March rollout, before the May update removed both the plan restriction and the country restriction.